Halfway through analyzing survey results, Ingrid noticed that Claude Code could no longer reach the local helper program that connects it to her database. She was ready to quit and lose her place when she read the notice beside it: `blocked by an unexpected stop earlier in this session (reconnect via /mcp)`.

The helper is an MCP server, a program that Claude Code connects to through the MCP open standard. The message relates to stdio servers that exit or fail to start. Hers stopped unexpectedly earlier in the session, and Claude Code has blocked it since. The text in parentheses gives the remedy, a command typed in Claude Code:

```
/mcp
```

Ingrid uses `/mcp` to reconnect the server.